**Telling whether a web fetch succeeded in a Claude API response**

To learn whether Claude's web fetch returned anything, read the `type` of the object nested in the result block of the Messages API response. A value of `web_fetch_result` means success, and that object supplies the `url`, the material as a `document` block under `content`, and the retrieval time in `retrieved_at`, which is ISO 8601 text or null. A value of `web_fetch_tool_result_error` means failure, identified by `error_code`. The outer block that wraps either outcome, together with a `tool_use_id`, is named `web_fetch_tool_result`.